**Questions and answers: reading Zoom Video SDK session data**

These answers draw on the Video SDK API reference in the `rest-api` skill of the partner-built Zoom plugin, part of the anthropics/knowledge-work-plugins repository.

*Where should path names come from?*
The reference file `video-sdk-api.md` is intended for discovering endpoints and taking inventory of them. It points to the skill's `examples/` directory for orchestration patterns only and says those examples are not the canonical source of path names.

*Which call lists the people in a session?*
Send `GET /videosdk/sessions/{sessionId}/users`, whose operation ID is `sessionUsers`.

*Can quality of service (QoS) be read for everyone or for one person?*
Both are available. `GET /videosdk/sessions/{sessionId}/users/qos` covers the session's users, and `GET /videosdk/sessions/{sessionId}/users/{userId}/qos` covers a single user.

*Which endpoint returns sharing/recording details?*
That is `GET /videosdk/sessions/{sessionId}/users/sharing`. It sits among the user endpoints and is separate from the cloud recording list.

*How are cloud recordings listed?*
The path depends on the range wanted. An account's recordings come from `GET /videosdk/recordings`, and one session's recordings come from `GET /videosdk/sessions/{sessionId}/recordings`.

*What happens with DELETE on the session's recordings path?*
`DELETE /videosdk/sessions/{sessionId}/recordings` deletes that session's recordings. To remove only one recording file, add its identifier: `DELETE /videosdk/sessions/{sessionId}/recordings/{recordingId}`.